A network administrator at a university is asked which address the web team should use when its automated code scan sends model requests through a proxy. One option is a name in the university's own zone, and another is a name that an outside vendor manages.

For the Claude Security plugin's GitHub Action, the model gateway should use a host name whose DNS the organization controls. The reason lies in the action's relay, which reaches each IPv4 address that the host name has, private addresses too. Whoever controls the DNS record therefore decides which addresses the relay contacts.

The administrator picks the university's own name and gives it to the team for the `model_base_url` input. She also tells whoever maintains the proxy how the credential arrives: the gateway key, set in `model_auth_token`, goes only as a bearer token.